One service account is enough to supply ZAK (Zoom Access Key) tokens for Zoom Meeting SDK bots, because a ZAK from any Zoom account works and need not belong to a participant. Likewise, Meeting SDK apps should keep generating JWT signatures, since the deprecation applies only to the JWT App Type. Assuming the opposite on either point appears among the common mistakes listed in the bot-authentication reference of the partner-built Zoom plugin, found in anthropics/knowledge-work-plugins.